Working on slow hotel Wi-Fi, Lucía opens one of her unattended Claude Code tasks and, ten seconds later, gets `Couldn't start the background service`. Another Claude Code window on her laptop happens to be downloading an update through npm.

Her task is a background session in agent view, the research-preview screen that `claude agents` opens. Before Claude Code v2.1.257, opening or dispatching one while another Claude Code process was downloading an npm update waited only ten seconds, so the open failed while the download was still running. Version 2.1.257 lengthened the wait to as much as two minutes while the install runs. The wait still has a limit: past it, the attempt fails with `Claude Code is being updated by npm on this machine`, which names the cause. If Lucía sees that message on a newer version, she can let the install finish and open the session again.